Lucía, a technical writer, wants a Claude Code command that shortens a pasted sentence into a heading, always in the same format, without involving her ongoing conversation. A mod can do this with one call to `$.model.complete` from the mods API.

She passes `model` and `prompt`, and `prompt` becomes the user message. For instructions such as a role or an output format, she also passes `system`, which becomes the system prompt. With a `/heading` command already registered, the hook looks like this:

```javascript
on('command.run', { command: 'heading' }, async ($, e) => {
  const r = await $.model.complete({
    model: 'haiku',
    system: 'Rewrite the text as a short heading.',
    prompt: e.args,
    maxTokens: 20,
    timeoutMs: 15000,
  })
  return { text: r.isAnswered ? r.text.trim() : 'No answer' }
})
```

`system` is optional. `maxTokens` and `timeoutMs` are further options, and `effort` is another. The type declarations for her Claude Code build list the rest.